**Customer protections that Linked billing doesn't carry over**

Linked billing, a beta Claude Platform OAuth feature, lets an app bill Claude API requests to a customer's Claude organization. Four of the customer's own arrangements don't apply to those requests: zero data retention (ZDR), a business associate agreement (BAA), customer-managed encryption keys (CMEK), and the IP allowlist. The requests run in the app owner's organization, under the app owner's data retention and encryption keys.